**I'm new to this. I just set up our Claude Platform organization, clicked Refresh on our linked cloud account, and the Verification Portal claims it can't find any organization. Did I break something?**

If the message reads “No Claude Platform organization was found for this account”, the first thing to try is waiting. When the organization was created recently, as yours was, give it a few minutes and then click **Refresh** on the linked account again.

That advice is for newly created organizations. If yours isn't new, or the message keeps appearing, contact your Anthropic account team or Anthropic support, and tell them your organization's name, the cloud account's ID, and the exact message.